Build or borrow is the question at a small wine-club startup. Its engineer knows Playwright well and is tempted to write all the browser-operating code for an agent that reads vineyards' release calendars.

For the browser and computer toolsets, beta classes in Anthropic's Python and TypeScript SDKs, that code is called the driver, and the recommended order is to borrow first. With a driver from a provider, an agent takes a few lines of code. Browser Use, Browserbase and E2B publish drivers for the browser toolset, while Daytona and E2B publish drivers for the computer toolset.

Writing a driver is an advanced case, meant for when no provider's driver fits. The engineer should therefore evaluate the published browser drivers against the calendars, and reach for a browser automation library such as Playwright only if none of them suits the job.